When Claude had the context it needed, clearly tried, and still produced a wrong result, a user should move up to the next model. Before reaching that point, a result that falls short of expectations calls for raising the effort setting on the current model. This order, effort first and model second, is Anthropic's advice for any of its models, given in the November 12, 2026 article "Using Claude Opus 5.5 as your daily driver for knowledge work."